**The compaction block**

A compaction block is what the Claude API returns for a request that includes the `compaction` setting, `{"type": "summarize"}`. The response holds one such block instead of a normal reply, and the block contains Claude's summary of the conversation in plain text. It is part of server-side compaction, a beta feature enabled by the header `compact-2026-09-04`. A summary doesn't always come back, so look at the response's `stop_reason` before using the block.